**`USER_EXAMPLES = []` before regenerating**

`USER_EXAMPLES` is the list of example variable values in the Claude Cookbook notebook "Generate synthetic test data for your prompt template". Setting it back to an empty list clears the test cases collected so far and leaves `planning_text`, Claude's plan for the values, untouched. After editing that plan, the Python notebook does this reset and then calls its helper `get_test_data` again, so the new test case is generated from the edited plan with no earlier examples passed in.

```python
USER_EXAMPLES = []
result = get_test_data(prompt_template, USER_EXAMPLES, planning_text)
```